**Keeping a plugin marketplace on a network drive**

A team that stores its Claude Code plugin marketplace in a folder on a network drive will see Claude Code ignore the catalog and stop loading its plugins unless that folder is trusted. Committing a declaration to the project doesn't help, because entries in a repository's `.claude/settings.json` and `.claude/settings.local.json` don't grant this trust. Only user settings or managed settings do, and the key to declare the marketplace under in those settings is `extraKnownMarketplaces`.